Arjun pushed a new release of his DevOps plugin, and the listing check produced neither a pass nor a fail. He considers pushing empty commits to shake something loose.

He should read the plugin's page first. If Anthropic's directory can't fetch a commit, or a scan ends without a result, the plugin's page in the developer portal says which of two situations applies: the directory retries on its own, or something in the repository needs fixing. He reaches the page at claude.ai/directory/manage by opening the plugin from **Submissions**.

When the page says the directory will retry, the next attempt doesn't depend on him. When it points to the repository, Arjun fixes the problem on GitHub. After any fix, he selects **Check for new commits** on the plugin's page, which runs the scan again.